**Confession: our self-hosted Claude Managed Agents 0.17.0 install still uses the server API key from the sample config. Can I fix it after upgrading?**

Fix it before. The sample value, `<pick-a-strong-server-api-key>`, is publicly known, and when you upgrade from 0.17.0 or earlier, the new release doesn't start with it. Replace it on the release that's running now, at a time when no session is running. Generate the new key like this:

```bash
openssl rand -hex 32
```

Once your servers restart, any client that still sends the sample key gets a `401` error, so hand out the new key before starting your clients again.